**Testing that my Claude Code policy mod blocks something is easy. How do I prove it let a harmless mod through?**

Have the harmless mod give an answer that differs from your stub's, then check which answer comes back. A stub answers an event in Claude Code's place:

```typescript
import { expect, test, tier } from 'claude-code/testing'

tier('prepend')

const reader = {
  name: 'reader',
  register(on) {
    on('tool.call', async ($, e, next) => {
      return { result: 'reader answered' }
    })
  },
}

test('admits a mod that starts no process', { plugins: [reader] }, async ($, on) => {
  on('tool.call', () => ({ result: 'claude code answered' }))
  const out = await $.tool.call({ tool: 'Bash', command: 'ls' })
  expect(out).toEqual({ result: 'reader answered' })
})
```

Because the policy stops nothing, `reader` loads and its `tool.call` hook answers before the call reaches the stub. Getting `reader answered` instead of `claude code answered` is your evidence that the mod loaded.